**I'm a developer, not a marketer. I assumed the Customer.io plugin for Claude only deals with emails and segments, so there's nothing in it for me. Correct?**

No, the plugin also lists engineering tasks. Its Claude marketplace listing says the Customer.io plugin lets users add the Customer.io SDKs to their apps. It also says users can set up integrations with their data warehouse, their CRM and other tools. These sit alongside the marketing uses in the listing, such as building segments in Customer.io Journeys and drafting Design Studio emails. Claude is connected to Customer.io through the official Customer.io MCP connector.